A developer's command-line assistant for system administrators prints nothing until Claude's answer is complete, and then dumps it all at once. She wants words to show up in the terminal while they are being generated.

The Anthropic Python SDK handles this through Messages API streaming, which delivers the response incrementally. Open the stream as a context manager with `client.messages.stream()`, then iterate over `stream.text_stream`, which yields text as it arrives:

```python
client = anthropic.Anthropic()

with client.messages.stream(
    max_tokens=1024,
    messages=[{"role": "user", "content": "Hello"}],
    model="claude-opus-5-6",
) as stream:
    for text in stream.text_stream:
        print(text, end="", flush=True)
```

This example calls `claude-opus-5-6`. Passing `end=""` keeps Python from adding a newline after each fragment, and `flush=True` pushes each fragment to the terminal immediately.